To tell when a Claude Managed Agents session event finished processing, read its ISO 8601 timestamp, `processed_at`, which all persisted events have along with `id` and `type`. That guarantee covers persisted events. Stream-only previews hold just the `id` of the event being previewed, and those previews are named `event_start` and `event_delta`.